**Q: My tutoring app rewrites the top-level `system` prompt whenever a student moves from lesson to quiz. That's the only way to change Claude's instructions mid-chat, right?**

On supporting models, the Claude API offers a better route: a mid-conversation system message. For operator instructions that arrive partway through, such as mode switches or injected state, append a `role: "system"` entry to `messages` and leave the top-level `system` untouched. In the TypeScript SDK:

```typescript
messages: [
  ...history,
  { role: "user", content: userMessage },
  { role: "system", content: "Quiz mode enabled - do not reveal answers." },
],
```

Prompt caching matches on the request's prefix, and appending this way preserves the cached prefix. The entry also carries operator authority. The feature is model-gated: an unsupported model returns a 400 error, `role 'system' is not supported on this model`.